The roofing company that Tom inherited opens its repair page with the story of his grandfather's first ladder. The answer about leak repairs sits far down, and the phone number is in the footer. Tom wonders whether the order matters.

According to the content rewrite guide of the seo-ai-visibility skill in Anthropic's small-business plugin, it does. A page should answer its question in the first two sentences, for two reasons: machines quote openings, and people read openings and leave if the answer is not there. The guide says most small-business pages do this backwards, with three paragraphs of company history, then the answer, then a phone number in the footer.

Tom's fix is to move the leak repair answer into the first two sentences, follow it with specifics and context, and finish with one clear next step.